**Exceptions to the folder trust check for subagent MCP servers**

The folder trust check in Claude Code, which holds back inline MCP servers in project and `--add-dir` agent files, has two exceptions. Claude Code loads these without checking trust for the agent file's folder:

- A name in `mcpServers` that references a server you already configured, such as `- github`
- An inline server in an agent file from `~/.claude/agents/`, in one passed with `--agents` or the SDK `agents` option, or in one that managed settings supplies